Comparing folders after the holidays, an analyst at a sports-equipment maker finds that an early-December export of Claude chats has fewer attachments than the conversations mention. The error log has rotated, except for a few lines reading 400 `Invalid claude_gen_file_id format`.

That error came from a Compliance API bug, present until December 11, 2026, in which the generated-file download and metadata endpoints rejected IDs starting with `claude_file_`. The December 28, 2026 release notes gave two recovery paths:

1. Where the failed IDs were kept, retry them. The endpoints accept every ID in a chat message's `generated_files` array.
2. Where the IDs were not kept, export the chats again and download any files that are missing.

The analyst can retry the IDs still in the log and use a fresh export for the rest. The integration code that sends these IDs needs no change.